The example prompt in Claude Academy's "Turn research into presentations" use case, written for Claude.ai, concerns a group paper on sleep quality and academic performance. It sets the scene as a 12-minute talk shared by 4 presenters before a mixed audience of professors and students. Claude is asked to extract the 3-4 most compelling findings, create a narrative that builds from problem to insights to implications, and design visual slides that simplify complex data without losing accuracy. Two deliverables are requested: a Canva slide deck outline and a speaker notes document.